**`$.ui.open` in a Claude Code mod**

`$.ui.open` opens a pane, an area that a Claude Code mod (a plugin with hook code) fills with its own content. A mod can call it from a `command.run` hook so that a slash command opens the pane. Setting `focus: true` gives the pane the keyboard, and `closeOnEscape: true` lets Esc close it. The `return {}` in this JavaScript example means nothing is printed in the transcript.

```javascript
on('command.run', { command: 'hello-tabs' }, async ($) => {
  await $.ui.open({ id: 'hello-tabs', title: 'Hello tabs', focus: true, closeOnEscape: true })
  return {}
})
```